Installing a Skill can leave a Claude agent worse off than before. It may fire at the wrong moment, clash with Skills already in place, or give weak guidance. To screen for this, an organization checks triggering accuracy, isolation behavior (working alone), coexistence (not harming other Skills), instruction following, and output quality before release. These checks are the approval gates for Agent Skills, and no Skill should enter production without being evaluated.